Hana, a technical lead at a logistics firm, is reviewing a proposal to hook the team's Claude-based assistant up to a ready-made component that fronts an outside service. A colleague described it as "just a bag of functions," and she wants an accurate list of what such a component holds before she approves the design.

The component is an MCP Server, part of Model Context Protocol (MCP), the communication layer that provides Claude with context and tools. An MCP Server contains three kinds of things: tools, prompts, and resources. Her colleague's description covers only the first. The tools are pre-built, each with a schema and a function already defined. The firm's own server acts as the MCP Client and connects to the MCP Server that holds all three. Hana corrects the design note to list tools, prompts, and resources.